**Q: Can Claude tell me whether my printed shelf bracket will hold weight?**

It can estimate that with a stress test. In Claude 3D Builds (beta on Pro, Max, and Ultra plans), you add one by asking in the chat, and it estimates whether a part might bend or break under a load. The test has real limits. It examines one part at a time and leaves out joints, tipping, and sudden impacts. It also may not fully account for infill, meaning how solid the inside of the print is. Passing therefore doesn't guarantee the bracket will hold. If a failure could hurt someone, have a qualified person review the design.